The external key validate endpoint of the Claude Platform Admin API, `POST /v1/organizations/external_keys/{external_key_id}/validate`, tests a customer-managed encryption key (CMEK) and answers with a `status`. When handling a key event from organization webhooks (beta), branch three ways:

* `failure`, and the `error` message says to try again: follow the message, then validate once more.
* `failure` with a different message: troubleshoot CMEK to find the fix.
* `success`: go on to test each workspace that uses the key, because validation exercises no more than one.